**Staying on AWS but moving to Claude Sonnet 5: where do I count tokens?**

*We size prompts for Claude Sonnet 4.6 on bedrock-runtime today and it works nicely. We'd like the same check for Claude Sonnet 5 without leaving AWS. Options?*

Use Amazon Bedrock or Claude Platform on AWS. Both offer Messages API token counting, the estimate of input tokens you get before sending a message, for all models.

Amazon Bedrock (bedrock-runtime) won't do it. Its token counting runs through Amazon Bedrock's `CountTokens` API and stops at four models: Claude Opus 4.6, Claude Opus 4.5, Claude Sonnet 4.6 and Claude Haiku 4.5. Your current check works because Claude Sonnet 4.6 is one of them. Any model outside those four, Claude Sonnet 5 included, needs one of the other two AWS platforms.